The instruction methods in Claude Code (CLAUDE.md files, rules, skills, subagents, hooks, output styles and system-prompt appends) each trade context cost against authority, according to Anthropic. What these methods influence is Claude's behavior. Anthropic treats two other dials as separate from them: the model chosen and the effort level chosen, which control how capable Claude is and how hard it works.